Two Claude Enterprise members can sit at opposite extremes: one has no spend limit at all, and the other is held to the usage included in their plan. The Spend Limits API tells them apart in each member's effective row, which reports the resolved limit and is listed by `GET /v1/organizations/spend_limits/effective`. The unlimited member shows `null`, while the member restricted to included usage shows the string `"0"`. Both values appear in the nullable `amount` field, so code that reads `null` as zero reverses the meaning.